**The TRES Finance Plugin for Claude Code: An Overview**

The TRES Finance plugin is the official Claude Code plugin from TRES Finance (tres.finance). Its scope covers three areas: blockchain accounting workflows, ledger management and transaction analysis. The plugin is listed in Anthropic's anthropics/claude-plugins-community repository, a read-only mirror of the community plugin marketplace. That repository is deprecated. It will be archived and then deleted, and its README sends users to claude.ai/plugins instead, warning that plugins installed from the old marketplace may stop loading and should be installed again from the new location.

Inside the plugin, the work is divided among 20 skills, each kept in its own folder under `skills/`. A `.mcp.json` file holds the TRES Finance connector for MCP (the Model Context Protocol), which several skills use to query and change data in TRES. The `.claude-plugin/` folder contains two files: `plugin.json`, with the plugin's metadata and userConfig, and `marketplace.json`, with its marketplace listing.

Most skills handle one accounting task. `tres-explorer-tx-to-ledger` is a representative case: the user supplies a blockchain explorer URL or a transaction hash, and the skill parses the on-chain data into a structured entry for the TRES Finance ledger.

A smaller group of skills serves as utilities:

- `tres-upload-tx-header-validation` checks the headers of bulk transaction CSV files.
- `tres-settings-management` manages organization and platform settings through MCP.
- `tres-request-skill-update` sends feedback about the plugin through MCP.